A new data manager finds records for people who signed the consent form but never started treatment because a lab value fell outside the required range. He needs to know what to call them and what the protocol should say about them. The NIH-FDA Phase 2/3 clinical trial protocol template, part of the clinical-trial-protocol skill in Anthropic's anthropics/healthcare repository, calls them screen failures: participants who consented to the trial but did not meet one or more required criteria during the screening procedures. Its example text describes them as participants who consent but are not subsequently randomly assigned to the study intervention or entered in the study. Section 5.4 Screen Failures should indicate how they will be handled in the trial, including, when applicable, the conditions and criteria under which re-screening is acceptable.